**Q: If I point our Claude Code self-hosted runner at Amazon Bedrock, session content stops going to Anthropic, correct?**

That's not correct. Sessions in a Claude Code self-hosted environment (public beta, Team and Enterprise plans) use the Anthropic API for model inference by default. You can configure a runner, the program that executes sessions on your hosts, to send model requests to Amazon Bedrock or Google Cloud's Agent Platform. Session content goes to Anthropic in both cases.

The switch also has a cost to plan for. On a runner configured for Bedrock or Agent Platform, server-managed settings and organization policies from claude.ai don't reach sessions.